**One size versus individual fit: two comparisons from Syracuse University**

In a customer Q&A with Anthropic, Jeff Rubin, Chief Digital Officer at Syracuse University, described two places where he wants Claude to replace a uniform process with an individual one.

**In the classroom**

*Existing approach.* Teachers lecture, students take notes, and an assessment follows. Rubin said this has not changed in over a hundred years. With 200 students or 15, some find the pace too fast and others too slow, and the teaching cannot be individualized. Changing pedagogy fundamentally is his biggest aim, and he expects AI to make individualization possible.

*What he is trying to build.* After a lecture, the professor issues a case study challenge on the material. Claude assesses where each responding student is and gives tailored feedback. The results feed learning analytics, so the professor has a real picture of where students stand. That picture shifts every class, because a student may struggle with one topic and excel at the next.

**In class search**

*Existing approach.* Search was keyword-based, and Rubin called it broken. Typing "AI" brought up painting classes, because the letters A-I are in the word. A student could not say, "I've taken these classes, and I have this internship, what's next?"

*What Syracuse launched.* Clementine, released the week of the interview, takes natural-language questions and returns answers specific to the student's situation. According to Rubin, it uses Claude Opus 4.6 and custom MCPs, its links to university data, to query millions of rows of enterprise data in real time. He said it helps ensure that students take classes aligned to the careers they want, offering tailored information instead of course numbers with no context and no "why."